**Q: I put one server into `networkPolicy.egress.mcpServers`, which used to be empty, and now the MCP tunnel proxy can't reach the servers that worked yesterday. I assumed the list only adds permissions. What happened?**

The first entry also takes something away. In the Helm chart for MCP tunnels in Claude Enterprise, with the egress policy on, an empty `networkPolicy.egress.mcpServers` list comes with a default rule that allows all pods in the release's namespace. That rule ends as soon as the list has one entry, so servers that depended on it need entries of their own.

Add your other MCP servers to the list, then apply the change. Whenever you fill an empty list, include every server in that first edit.